A librarian tracks daily loans for fiction, nonfiction and children's books in a pandas table and wants one line per collection across the year.

The time-series pattern in the data-visualization skill, part of the Data Analyst plugin in Anthropic's knowledge-work-plugins repository, fits a table `df` with `category`, `date` and `value` columns. It loops over `df.groupby('category')` and plots each group as its own labeled line with `linewidth=2`. A framed legend goes at upper left, and `fig.autofmt_xdate()` formats the dates on the x-axis.

```python
fig, ax = plt.subplots(figsize=(10, 6))

for label, group in df.groupby('category'):
    ax.plot(group['date'], group['value'], label=label, linewidth=2)

ax.set_title('Metric Trend by Category', fontweight='bold')
ax.set_xlabel('Date')
ax.set_ylabel('Value')
ax.legend(loc='upper left', frameon=True)

# Format dates on x-axis
fig.autofmt_xdate()
```